**Model IDs for a compaction allowlist**

*Config validation. Need every model ID that accepts the `compaction` parameter.*

On-demand compaction, the Claude Platform beta (header `compact-2026-09-04`) that returns a conversation summary when your application requests one, supports 18 models:

- **Fable:** `claude-fable-5-2`, `claude-fable-5-1`, `claude-fable-5`
- **Mythos:** `claude-mythos-5-2`, `claude-mythos-5-1`, `claude-mythos-5`, `claude-mythos-preview`
- **Opus:** `claude-opus-5-6`, `claude-opus-5-5`, `claude-opus-5`, `claude-opus-4-8`, `claude-opus-4-7`, `claude-opus-4-6`
- **Sonnet:** `claude-sonnet-5-6`, `claude-sonnet-5-5`, `claude-sonnet-5`, `claude-sonnet-4-6`
- **Haiku:** `claude-haiku-5-5`

You can also confirm support programmatically: call the Models API with the beta header and read the model's `capabilities.compaction` field.